**Q: I was browsing the anthropics/anthropic-sdk-typescript repo and spotted some handy-looking modules under `src/internal`. Can I build on those in my own app, or could an upgrade break me?**

An upgrade could break you. In the Anthropic SDK for TypeScript, published on npm as `@anthropic-ai/sdk`, the modules in the `src/internal` directory are not part of the package's public API, meaning the interface it offers for outside use. The directory's README states that these modules "will change between releases," so code that depends on them may stop working when you move to another version.

The SDK's getting-started example imports the client from the package itself:

```js
import Anthropic from '@anthropic-ai/sdk';

const client = new Anthropic({
  apiKey: process.env['ANTHROPIC_API_KEY'], // This is the default and can be omitted
});
```